Foreign geometry turning up in an Autodesk Fusion document is treated as a failure, not something to work around. Nothing is built on top of it; the design step stops for that line of the quote, and the user is asked to restart Fusion. This rule governs step 7 of rfq-to-quote, the Claude for Manufacturing skill that takes a customer's RFQ through to a quote using an internal estimating model.